Tool use pricing on the Claude API has three components. The first is the total number of input tokens sent to the model, and that total includes everything placed in the `tools` parameter. The second is the number of output tokens the model generates. The third applies to server-side tools, which Anthropic runs on its own infrastructure: they can carry additional usage-based pricing, such as the per-search charge for web search.